Short-lived AWS credentials, complete with a session token, are all that a contractor receives for a Python tool that writes plant-care cards for a garden center. The Anthropic Python SDK's `AnthropicBedrock` client accepts them and calls Claude on Amazon Bedrock's `bedrock-runtime` endpoint:

```python
from anthropic import AnthropicBedrock

client = AnthropicBedrock(
    aws_access_key="<access key>",
    aws_secret_key="<secret key>",
    aws_session_token="<session_token>",
    aws_region="us-west-2",
)

message = client.messages.create(
    model="global.anthropic.claude-opus-4-6-v1",
    max_tokens=256,
    messages=[{"role": "user", "content": "How often should a fern be watered?"}],
)
print(message.content)
```

`aws_session_token` is the argument for temporary credentials. The explicit keys are optional: the default AWS credential providers, such as `~/.aws/credentials` or the `AWS_ACCESS_KEY_ID` and `AWS_SECRET_ACCESS_KEY` variables, can supply them. Claude Opus 4.6 doesn't support API version `2026-10-21` on Bedrock, which the latest SDK sends by default, so install the earlier major version with `pip install -U "anthropic[bedrock]<2"` and keep it pinned.